**"What exactly will you be sending us?"**

Before approving a new integration, the identity administrator at a landscaping company asks what the crew-planning agent will post to the OAuth token endpoint. The agent runs on a self-hosted Claude Managed Agents server that uses the `oauth_exchange` credential supplier, which trades an assertion (a signed statement from the company's callback) for a short-lived gateway token.

The answer is in the `exchange` block:

```yaml
exchange:
  token_url: "https://login.example.com/oauth2/token"
  grant_type: "urn:ietf:params:oauth:grant-type:jwt-bearer"
```

`token_url` names the endpoint. By default, the server sends it just two things: the `grant_type` value and the assertion. The administrator replies that this endpoint also requires a scope. Four optional fields can be added to `exchange` when an endpoint requires more: `client_id`, `scope`, `params`, and `auth`. The developer adds `scope` under `inference.credentials.exchange` and leaves the other three out.